Auditors and regulators already accept tools such as Jira, Figma, change boards and requirements systems with regulatory traceability, and other teams rely on them, so a new markdown-based workflow cannot easily push them out. The practical rule is to pick, artifact by artifact, which single system holds the authoritative version, and to let the others keep a copy or a link to the original. Different artifacts may have different homes. This guidance comes from the "Legacy systems and the source of truth" sidebar in Anthropic's "The AI-native SDLC playbook."